**Short Python snippet, please: send a message to a Claude Managed Agents session from within a custom OpenTelemetry span.**

Get a tracer, open a span, and call the Anthropic Python SDK's `client.beta.sessions.events.send` inside it. Here `client` is your `anthropic.Anthropic()` client and `session` is a Managed Agents session that you already created.

```python
from opentelemetry import trace

tracer = trace.get_tracer("my-service")

with tracer.start_as_current_span("summarize_issues"):
    client.beta.sessions.events.send(
        session.id,
        events=[
            {
                "type": "user.message",
                "content": [{"type": "text", "text": "Summarize the open issues"}],
            },
        ],
    )
```

SDK tracing has to be set up in your application first. With it in place, the `summarize_issues` span contains the SDK span, which contains the Claude API span. Send all of them to the same observability platform so that it can display one trace.